**I believe there's a lease expiry report among the Yardi Deal Manager plugin's tools for Claude. True? And what other reports are there?**

That is true. The expiry tool is `dm_reports_get_leasing_expiry_report`, one of three reporting tools that the Yardi Deal Manager plugin for Claude provides:

```
dm_reports_get_activity_report
dm_reports_get_leasing_activity_report
dm_reports_get_leasing_expiry_report
```

The other two both have "activity" in their names and are easy to confuse. `dm_reports_get_activity_report` is named for an activity report, while `dm_reports_get_leasing_activity_report` is named for a leasing activity report, and the plugin lists them as separate tools. All three share the `dm_reports_` prefix.